**Handing a local tool's output back to the agent**

After your code runs a custom tool that a Claude Managed Agents agent asked for, the session still needs the result. Build an event that pairs the output string with the ID of the originating `agent.custom_tool_use` event (`call.id`), give it the type `user.custom_tool_result`, and post it with the Python SDK's beta method `client.beta.sessions.events.send`. The Claude Cookbook collects one result per pending call into a list, with `BETAS` as the application's beta values:

```python
results = []
results.append({
    "type": "user.custom_tool_result",
    "custom_tool_use_id": call.id,
    "content": [{"type": "text", "text": output}],
})
client.beta.sessions.events.send(session.id, events=results, betas=BETAS)
```